A mistake in a litigation matter's history is fixed by adding to the record, not by rewriting it. The earlier entry in `history.md` stays as written, and a fresh entry points back to it and supplies the correction. This handling of past entries is a stated limit of `/matter-update`, the skill for logging matter developments in the litigation-legal plugin that Anthropic publishes in its anthropics/claude-for-legal repository on GitHub.